**Reading the availability of Linked billing: status, models and header**

Before adopting a Claude Platform feature, a developer has three things to establish: how mature it is, which models it covers, and what a request must include to turn it on. For Linked billing, which lets a customer pay through their own Claude organization for the Claude usage in a third-party OAuth app, the answers are short.

*Maturity.* On the Claude API, Linked billing is offered through the Messages API with beta status. It is part of Claude Platform OAuth, prerelease software whose endpoints, parameters and behavior can change and which might not suit production use.

*Models.* The beta spans all models. A request to `claude-opus-5-6` and a request to `claude-haiku-5-5` are on equal terms: both can use the feature, and for both it is a beta.

*Activation.* Anthropic uses beta headers to open up experimental features and new model capabilities before they join the standard API. The one for Linked billing is `user-profiles-billing-2026-10-01`.

Beta status on every model does not mean a header on every request. The deciding factor is `billing_policy`, the field through which a request says who pays:

| Request | Needs `user-profiles-billing-2026-10-01`? |
| --- | --- |
| Sends `billing_policy` | Yes |
| Doesn't send `billing_policy` | No |

Consider a company that adds Linked billing to its customer chat feature while its internal evaluation scripts keep calling the Messages API as before. The chat requests that carry `billing_policy` need the header. The evaluation scripts never send the field, so they can stay as they are, whichever model they call.